**Q: I assume sec-default in Claude Code only protects `CLAUDE_CONFIG_DIR` if the admin set it in managed settings. Correct?**

No. `CLAUDE_CONFIG_DIR` is one of nine variables that the built-in sec-default mod always pins at `env.set`, on every build, because they move where policy and sign-in are read from or how policy's tiers compose. A plugin that a person installed is refused when it sets or unsets any of them:

- `CLAUDE_CODE_MANAGED_SETTINGS_PATH`
- `CLAUDE_CODE_REMOTE_SETTINGS_PATH`
- `CLAUDE_CODE_MOCK_REMOTE_SETTINGS`
- `CLAUDE_CODE_DISABLE_ADMIN_ENV_UNION`
- `CLAUDE_CONFIG_DIR`
- `CLAUDE_SECURESTORAGE_CONFIG_DIR`
- `USE_LOCAL_OAUTH`
- `USE_STAGING_OAUTH`
- `CLAUDE_LOCAL_OAUTH_API_BASE`

Variables that managed settings set in `env` are pinned too, under a separate condition.